# Reading a Commit History: A Release-Notes Agent Takes Shape

Three commits in a small repository show a Claude Managed Agents setup being built for `ant apply`, the command in Anthropic's `ant` CLI that syncs resource files to the Claude API.

**Commit 1: "add agent file".** The new file, `agents/release-notes.md`, splits in two. YAML frontmatter holds the agent config, and the Markdown below the closing `---` becomes the system prompt.

```markdown
---
name: Release Notes Writer
model: claude-sonnet-5-6
tools:
  - type: agent_toolset_20260401
    default_config: {permission_policy: {type: auto}}
    configs:
      - {name: web_fetch, enabled: false}
      - {name: web_search, enabled: false}
---

You turn merged changes into short release notes.
```

This agent has no use for the web, so the two `configs` entries disable `web_fetch` and `web_search` within the toolset.

**Commit 2: "add environment and skill".** `environments/cloud.yaml` is the environment create body:

```yaml
name: summarizer-env
config: {type: cloud, networking: {type: limited, allow_package_managers: true}}
```

The commit also adds `skills/pr-summary/SKILL.md`. A directory with `SKILL.md` at its root is a skill.

**Commit 3: "first apply".** The author ran `ant --version` first, looking for 2.18.0 or newer, since older builds can refuse to apply some agents and deployments. Two commands followed:

```sh
ant apply --dry-run -v agents/release-notes.md environments/cloud.yaml
ant apply agents/release-notes.md environments/cloud.yaml
```

The dry run listed every field of the plan and left the API untouched. The second run showed the plan and waited at (y)es / (n)o / (d)etails, which works only in a terminal. The commit contains the resulting `claude-lock.json`, and from here a bare `ant apply` reconciles the files that the lock file tracks.